**How to Connect Ontra to Claude**

This guide covers adding the Ontra MCP Server, the plugin that lets Claude query Ontra data.

1. Open the Ontra listing in the Claude marketplace and select "Add to Claude." The link opens in a new tab.
2. Complete the OAuth flow, a sign-in step in which you authorize the connection using your Ontra credentials. Ontra's listing says the whole setup takes about a minute.
3. Ask a question about your Ontra data from within Claude.

Once connected, the server makes five tools available:

```
atlas_list_accounts
atlas_search
atlas_get
atlas_discover
system_info
```

Four of the tool names begin with the prefix `atlas_`; the fifth, `system_info`, does not.

The results you get depend on your Ontra account. Ontra states in its Claude marketplace listing that the server's results respect existing Ontra permissions, which means you will see only data that your Ontra access already covers. If an agreement or fund is outside your permissions in Ontra, the listing's description indicates it will stay outside your results in Claude as well.